**People are seeing "Failed to call tool" in Claude since IT revoked a Microsoft 365 permission. How do we stop that?**

That error fits the change IT made. After a Microsoft permission is revoked in Microsoft Entra, a tool in Claude's Microsoft 365 connector that needs the permission can fail with a message such as "Failed to call tool". On Team and Enterprise plans, keep Claude from trying the tool by also blocking it in Claude. Go to **Organization settings > Connectors**, open the menu in the **Microsoft 365** row, select **See details**, find the tool permissions, and set that tool to **Blocked**. A blocked tool can't be used through this connector by Claude for any member.